"The dairy cooperative cancelled, and we already rerouted their requests. Is there anything else to undo?" asks a developer at a startup that builds herd-management software on Claude.

The startup offers Enterprise Frontier Safeguards (EFS) to its customers on Claude Platform. Besides moving traffic, a platform has two further actions for ending EFS for a customer: removing the customer's eligibility mark and deleting the customer's user profile, the record that carries the `programs.efs` status.

Each action changes what monitoring code sees. Once the mark is removed, `programs.efs` reads `null` (`None` in the Python and Rust SDKs, `nil` in Ruby, `Optional.empty()` in Java), and that result is expected. If a status change event names the cooperative in `data.user_profile_id` and retrieving that user profile returns a 404 error, the profile was deleted.